An auction house has approved its cataloguing agent for a lot-valuation tool. The developer worries that a colleague could build a second agent, point it at the same vault and get in too.

With workload authorization grants (beta) in self-hosted Claude Managed Agents, the server signs a JWT that identifies the agent, and the authorization server decides whether to trade it for an access token. To test the worry, the developer starts a session for an agent that the authorization server doesn't know, using the same MCP server entry and the same vault, and asks for the tool.

The verdict is in the servers' logs. For that session ID, they must show a `cause` of `grant_refused` and an `answer` of `invalid_grant`. Anything else is a failure: fix the cause, wait 5 minutes, and repeat every grant test in new sessions.